**Q: Why would an exam forecast from the claude-for-legal law-student plugin carry `[UNCERTAIN]` tags on some parts but not others?**

The exam-forecast skill separates two kinds of claims. It tells Claude to be confident about pattern analysis when the exams are clearly in front of it: which subjects appeared, how many questions per topic, and how often policy versus rule-application came up. Inferences about the upcoming exam are marked `[UNCERTAIN]` by default. The prescribed framing is: "based on the [N] past exams you shared, [topic] appeared in [M]. Your upcoming exam may emphasize it, or the professor may rotate — use this as a weighting for review time, not a prediction."